**Q: Are there AI uses that can get you banned from MCP even if you're upfront about them?**

Yes. The Model Context Protocol (MCP) AI Contribution Policy prohibits four things regardless of whether AI use is disclosed:

- opening overly verbose AI-generated issues that no human has edited
- posting AI-generated messages in the contributor Discord server
- posting AI-generated comments or replies in public issues, pull requests or discussions
- posting AI-generated multimedia, such as images, audio and videos

Any of these can lead to a ban from the `modelcontextprotocol` organization and its community spaces, and that ban can go as far as being permanent. Labeling the content as AI-generated does not make it acceptable.